An astronomy club's agent stacks telescope photos on a Linux desktop that still has a terminal icon and an application launcher in the taskbar. The volunteer who built it sees them as harmless clutter.

They are a real risk under the computer toolset, which is in beta in the Claude Python and TypeScript SDKs. Once a terminal, run dialog or launcher holds keyboard focus, the `type`, `key`, and `hold_key` tools run whatever Claude types. A click alone can also start a program. Since photo stacking needs none of them, the volunteer should take them off the desktop.

Suppose a later task does require a terminal. Two precautions then apply together: the `confirm` approval callable asks a person before both keyboard input and clicks, and the desktop is isolated so that a command reaches no further than the task needs.